An administrator at a publishing company is reviewing a teammate's script that follows agent sessions on AWS. She can see the region in the address and the credentials in the options, but nothing says which workspace the request is for.

On Claude Platform on AWS, the example request to the beta Claude Managed Agents Stream Events endpoint identifies the workspace with a header, not with a URL segment:

```bash
-H "anthropic-workspace-id: $ANTHROPIC_AWS_WORKSPACE_ID"
```

She asks her teammate to set `ANTHROPIC_AWS_WORKSPACE_ID` to the workspace's id and add that line to the curl call for `https://aws-external-anthropic.$AWS_REGION.api.aws/v1/sessions/$SESSION_ID/events/stream`, alongside the SigV4 signing options. The endpoint's reference lists `anthropic-workspace-id` as an optional string header, and the AWS example includes it. The Google Cloud (Anthropic managed) example handles this differently by placing the workspace id in the URL path.